While connecting a real-estate listing writer on Lambda to Claude, a developer is asked for the address of whoever signs the function's identity tokens. She is about to paste a value that a colleague used for a different AWS account.

That value would be wrong. Workload Identity Federation (WIF) authenticates an AWS workload to the Claude API with an AWS-signed token, and Anthropic needs the STS issuer URL for it. The URL is unique to each AWS account and has the form `https://<uuid>.tokens.sts.global.api.aws`.

Once Outbound web identity federation is enabled for the account, the **IAM > Account settings** page in the AWS console shows the URL in the **Get Token Issuer URL** field. It can also be retrieved with Python and boto3:

```bash
python3 -c "import boto3; print(boto3.client('iam').get_outbound_web_identity_federation_info())"
```

She copies her own account's URL and registers it as the federation issuer.